**Problem set with solutions: will this agent save?**

In Claude Managed Agents (beta), an advisor is a model that the primary thread consults mid-turn, and the platform checks the agent-advisor pairing when the agent is saved. Start from this Python SDK call:

```python
agent = client.beta.agents.create(
    name="Migration writer",
    model="claude-sonnet-5-6",
    system="You write and test database migrations.",
    multiagent={
        "type": "multiagent_20261001",
        "advisor": {"type": "enabled", "model": "claude-opus-5-6"},
        "subagents": {"type": "disabled"},
        "workflows": {"type": "disabled"},
    },
)
```

**1. Is the pairing valid, and can the agent delegate?**
Claude Sonnet 5.6 pairs with a Claude Opus 5.6 advisor. The agent does the work itself. Both `subagents` and `workflows` default to on, which is why each is disabled explicitly.

**2. The advisor becomes `claude-opus-4-8` so the client can read the advice.**
This is invalid and returns a 400. That plaintext advisor fits only agents on `claude-opus-4-8` or below. Redacted advisors, whose advice the client cannot read, are the only option for agents on Claude Sonnet 5.5 and later, Claude Opus 5 and later, Claude Fable 5.1, Claude Fable 5.2, Claude Mythos 5.1 and Claude Mythos 5.2.

**3. The agent becomes `claude-mythos-5-2` and the advisor stays `claude-opus-5-6`.**
This is also a 400. Agents on Claude Mythos 5.2 or Claude Fable 5.2 accept just two advisors, `claude-fable-5-2` and `claude-mythos-5-2`, so the advisor's `model` has to change along with the agent's.

**4. Must the advisor always be stronger than the agent?**
No, equals can pair. The save fails when the agent's model is more capable than its advisor, or when the advisor is under the minimum capability bar. The accepted combinations mirror the executor-advisor table of the Messages API advisor tool.